Code w/ Claude 2026 Tokyo ran its sessions primarily in English, with some presented in Japanese. The agenda marked the Japanese-language sessions; "The last mile is the spec" on the Founder stage, for example, was labeled as presented in Japanese. Live simultaneous interpretation was available in both directions throughout the event. Office hours were held in English.